**Q: Why does a Claude citation for my PDF have two page numbers? I expected just one.**

The two numbers mark the two ends of the cited passage. When citations are enabled on a PDF document block with `"citations": { "enabled": True }`, each citation Claude returns includes `start_page_number`, the page where the cited text begins, and `end_page_number`, the page where the cited text ends. The passage itself is in the `cited_text` field of the same citation. You can show these page numbers to users so they know where to look in the PDF. If you send a plain text document instead, you won't get page locations; Claude returns `CitationCharLocation` objects with character positions.